**I've always understood that Claude Code's Write tool refuses to overwrite a file until it has been read in the session. Yesterday it overwrote one with no read. Did the rule change?**

It changed for some models. Claude Code 2.1.228 (August 11, 2026) altered the Write tool so that newer models could overwrite an existing file they hadn't read in the current session. This brought Write in line with the rules of the Edit tool. Older models were left as they were and still had to read the file first.

The release note drew the line only as newer versus older models. On 2.1.228 or later, don't count on read-before-write as a guard that applies to every model.